A video-editing assistant has one custom tool that renders a preview slowly and another that fetches clip details quickly. Its developer knows that the Claude API expects all answers to one turn's tool calls in a single user message, and wonders how that works when a render is still going.

Async tools, an optional Claude API feature for slow custom tools, adjust the rule. The requirement to group results applies to each call's first `tool_result` block, the block type that answers a tool call. So the first block for the render and the first block for the clip lookup travel together in one user message. Any later blocks from the render, which is still running, go in later messages. Splitting the first blocks across separate user messages remains the wrong format for parallel tool use.